Suppose `~/.claude/settings.json` selects a metrics exporter and a repository's `.claude/settings.json` contains the block below. On Claude Code v2.1.282 or later, the repository's value wins over user settings. It loses, however, if the launch environment, managed settings, or a `--settings` file sets the variable.

```json
{
  "env": {
    "OTEL_METRICS_EXPORTER": "none"
  }
}
```

This precedence covers the telemetry-off values in project and local files: `none` on `OTEL_TRACES_EXPORTER`, `OTEL_METRICS_EXPORTER`, and `OTEL_LOGS_EXPORTER`, and off values like `0` on `OTEL_LOG_TOOL_DETAILS`, `OTEL_LOG_TOOL_CONTENT`, and `OTEL_LOG_USER_PROMPTS`.